A bike-repair shop's Flask booking app is about to accept agent status callbacks, and its developer has started hand-writing a signature check. The Anthropic Python SDK already does this for Claude Managed Agents webhooks (beta on the Claude API and Claude Platform on AWS, header `managed-agents-2026-04-01`).

Run `pip install "anthropic[webhooks]"`, then set `ANTHROPIC_WEBHOOK_SIGNING_KEY` to the `whsec_` secret shown when the endpoint was created. `anthropic.Anthropic()` reads it from the environment.

```python
from flask import Flask, request
import anthropic
import standardwebhooks

client = anthropic.Anthropic()
app = Flask(__name__)


@app.route("/webhook", methods=["POST"])
def webhook():
    try:
        event = client.beta.webhooks.unwrap(
            request.get_data(as_text=True),
            headers=dict(request.headers),
        )
    except standardwebhooks.WebhookVerificationError:
        return "invalid signature", 400

    if event.data.type == "session.status_idled":
        print("session idled:", event.data.id)

    return "", 200
```

`unwrap()` takes the body text and the headers, verifies the signature and returns the parsed event. It raises if the signature is invalid or the payload is more than 5 minutes old, and the handler answers 400.